**The hill-climbing loop in brief**

The hill-climbing loop for a Claude-powered app cycles through analyze, apply, run and record against a fixed eval. Two constraints are non-negotiable in every cycle. Transcripts outside the train split are never read, and neither the eval set nor the budget changes without going back to the user. The train split is the group of cases whose transcripts are examined to find failures.